While refactoring a billing module, a backend developer keeps a scratch file of follow-up chores that come up along the way. Later he retypes each chore as a new request, and half of them get forgotten.

Side-task suggestions in Claude Desktop's Code cloud sessions address this habit. Claude Desktop v1.40609.0, released on 2026-08-27, added them: during a cloud session, Claude can suggest follow-up tasks, and the user starts one with a single click. Each suggested task can run in one of three places: on the user's own machine, in the cloud, or in the same session. The release added the suggestions for cloud sessions specifically, so the developer should do the refactoring in a cloud session, then click a suggestion and pick where it runs instead of copying it into his file.